Priya is building a Claude Code plugin for her lab and keeps it in a marketplace folder on her laptop. After every small edit she raises the number in the manifest's `version` field, believing her changes won't show up otherwise.

She can drop that step. When a marketplace is added from a local path, a relative-path plugin in it loads in place, meaning Claude Code reads it from its path inside the marketplace folder and doesn't use a cached copy. Such a plugin loads its current source files at every session start, whatever its version string says. To see edits in a session that is already open, Priya runs `/reload-plugins`.

One consequence of loading in place is that Claude Code doesn't install Node.js dependencies into the source directory. Priya installs them there herself, or from a hook into `${CLAUDE_PLUGIN_DATA}`.